Four paragraphs into a streamed grant proposal, Claude stops with `stop_reason: "refusal"`. The developer of this nonprofit writing tool wants another model to carry on from paragraph four, so that the user doesn't watch the draft restart.

The Claude SDKs' client-side fallback middleware (beta), such as `BetaRefusalFallbackMiddleware` in Python, attempts exactly this. If the refusal permits it, the retry asks the next model in the fallback list to continue the partial output, on the same open stream. Should the API reject a request in that continuation form, the middleware sends the retry one more time without it. The tool therefore can't count on a continuation for every refusal. A refusal partway through a stream is also retried only when it has a credit token, which requires the `fallback-credit-2026-07-01` beta that the middleware sends by default.